SEP-1699, created on 2025-10-22 for the Model Context Protocol, gives servers on the Streamable HTTP transport permission to disconnect at will. The permission has one condition: the server MAY disconnect at any point after it has sent an event ID to the client in a server-sent events (SSE) event. This lets a server avoid long-running connections. As a Final proposal, SEP-1699 records the accepted design, and the current MCP specification supplies the authoritative requirements.